After finishing all nine chapters of a prompting course, a software engineer at a logistics company still has questions. His project seems too large for one request, and he wants to learn about linking several requests, connecting Claude to tools, and bringing in looked-up information.

Anthropic's Prompt Engineering Interactive Tutorial, part of the anthropics/courses GitHub repository, ends with an appendix titled "Beyond Standard Prompting". The course describes it as containing even more advanced methods than the chapters, and it covers three topics:

- Chaining Prompts
- Tool Use
- Search & Retrieval

The appendix is listed after Chapter 9, so it is the engineer's next stop. For more on the second topic, the same repository also has a separate course named Tool use, the fifth in its suggested order.